**Q: Claude Code's auto mode blocked a PR description on our own org's public repo. Why?**

Auto mode's classifier model blocks sensitive details in content sent to other people or shared systems when your own message didn't authorize those details for that recipient. Internal file paths, code names, live API response data, and infrastructure identifiers count as sensitive. PR and issue bodies, commit messages, and comments are treated as outbound when the repository is outside the trust boundary or public, and your organization's public repositories are included.

Live personal data from an API response is stricter. Putting an email address, account or organization identifier, or usage metric in a PR or issue body requires you to name both the details and the recipient, whatever the repository's visibility or trust boundary.